**`redacted_at` on a memory version**

`redacted_at` holds the RFC 3339 time at which a memory version in a Claude API memory store (beta) was redacted, or `null` if it never was. Once it is set, `content`, `path`, `content_size_bytes` and `content_sha256` are `null`, and `created_by`, the author of the change, stays as it was. `path`, the memory's path at the time of the write, is `null` if and only if `redacted_at` is set.

```json
{
  "redacted_at": "2026-03-15T10:00:00Z",
  "content": null,
  "path": null,
  "content_size_bytes": null,
  "content_sha256": null
}
```